**`events.list` after a reconnect: look for an open `ask` (Ruby SDK)**

`client.beta.sessions.events.list` supplies more than IDs for deduplication when a client rejoins a Claude Managed Agents (beta) session. The history may hold a tool call marked `ask`, meaning paused for approval, that has no confirmation and no result. Such a call still has to be answered, in the same way as a call that pauses live. While tailing, a `requires_action` idle is a cue to keep streaming, and each call gets its answer at its own event.

```ruby
in :"session.status_idle"
  # requires_action: keep streaming; answer each call at its own event
  break unless event.stop_reason.type == :requires_action
```